`user.define_outcome` is the event for defining an outcome in a Claude Managed Agents (beta) session. When a session with async tools is at `requires_action`, a request that carries both this event and a `user.message` event is rejected with status 400. To avoid the error, answer the calls first and define the outcome afterward.